To save money, a language-practice chat app on Claude Haiku 4.5 guesses each message's difficulty and resizes the reasoning allowance turn by turn: 1,024 tokens for small talk, 8,000 for grammar questions. Since that trick shipped, the cached conversation history keeps missing.

The resizing is the cause. The app uses extended thinking, the legacy setting in which `thinking.type` is `"enabled"` and `budget_tokens` gives Claude a thinking budget. When the budget changes from one request to the next, cached messages miss the prompt cache.

The fix is to choose one `budget_tokens` value when a conversation starts and send the same value on every later request in it. The budget is a target, so Claude Haiku 4.5 can stop well short of it, though it still thinks on each turn. Extended thinking is deprecated and returns a 400 error on Claude 4.7 and later.